**Four misconceptions about caching conversations with Claude**

These corrections apply to explicit prompt caching in the Claude Messages API, where a `cache_control` marker on a block (a breakpoint) sets what gets cached, using the default 5-minute lifetime.

**"Every block I ever marked must stay marked."** Each turn needs the marker only on the last block of the last message. Blocks that were marked on earlier turns aren't marked again. A request sent within 5 minutes still reads them from the cache, and doing so renews their lifetime.

**"Once the chat has a breakpoint, the one on the system message is redundant."** It has a job. After more than 5 minutes of disuse, the system message may be evicted from the cache. Leaving `cache_control` on it lets the following request add it back.

**"Replacing retrieved documents affects only the documents."** Take a prompt with breakpoints on tools, instructions, RAG (retrieved) documents and conversation, in that order. New documents allow reuse of the tools and instructions segments and nothing else. The conversation history comes later in the prompt, so it is invalidated as well.

**"A faster reply is the way to tell that caching works."** The response's `usage` gives direct evidence. In the Python SDK:

```python
print(response.usage.model_dump_json())
```

A correctly configured multi-turn chat shows this on each request:

- `cache_read_input_tokens` counts the conversation up to the previous turn.
- `cache_creation_input_tokens` counts the new assistant and user turns.
- `input_tokens` is minimal.